**When a `400` error is the result you want**

A failed request is the sign of success when you verify that dynamic workflows (beta) are off on a self-hosted Claude Managed Agents server. The test is an attempt to create an agent whose multiagent configuration enables workflows:

```json
{ "type": "multiagent_20261001", "workflows": { "type": "enabled" } }
```

A server with the feature turned off answers with status `400`, and the error contains the text `this server runs no workflows`.